`check_interval_minutes` is the argument that sets how often the Accounting Email Listener checks Gmail in continuous mode, the mode in which it keeps running between checks. The listener is a Python script in the email-agent demo of anthropics/claude-agent-sdk-demos, and its default interval is 5 minutes. Changing the value means editing the call in `accounting_email_listener.py`, for example:

```python
listener.run_continuous(check_interval_minutes=10)  # Check every 10 minutes
```